**Which tool fits which part of an image audit?**

Claude Opus 5.5 can check images against a written set of rules, whether those are brand guidelines for marketing assets, accessibility rules for UI screenshots or a style guide for design exports. The right product or feature around the model depends on the job.

**You have a handful of images.** A claude.ai chat with Opus 5.5 selected is enough. High-resolution image reading belongs to the model, so the reading quality on a few uploads matches what Claude Cowork delivers.

**You have a whole folder.** Choose Claude Cowork. It hands the model the full folder of assets and reference documents, provides the working context for something like 200 files in a single task, and allows the task to be scheduled.

**You need to know what customers actually see.** Exported files are one step removed from the published page. Claude in Chrome can open the live pages, for example from a CSV file of URLs, and run the same checks on what renders there. This catches a corrected file whose page still shows the old version.

**The findings have to become assigned work.** Connect Asana or Linear. Claude can then create a task for each high-confidence finding, containing the filename, the rule and the fix, so the audit ends in the tracker rather than in a chat.

**The same check recurs.** Once the rules and the grouping are right, save them as a skill, which keeps them written down and shortens the check to one line. Set that skill as a scheduled task in Claude Cowork, for instance every Friday at 2pm, to audit whatever is new in the folder and post the summary to a Slack channel.